Nobody on a tabletop-game rules assistant remembers ever choosing a Claude API version, yet its requests clearly carry one. The team uses Anthropic's Python SDK and wants to know how to reach `2026-10-21`.

With an Anthropic SDK, the installed package decides. Requests go out with whichever API version was current when that SDK's major version was released. To adopt `2026-10-21`, the team installs the first SDK release that uses it, which for Python is version 2.0.0 of the `anthropic` package.

One case is excluded. Amazon Bedrock offers `2026-10-21` only for Claude 4.7 and later models, so Bedrock calls to a model numbered 4.6 or lower remain on the SDK version they use today until they are switched to a newer model. The team should release the upgrade along with its breaking-change fixes, after testing against `2026-10-21`.